A security team or vendor that wants alerts when Inference hooks stop enforcing after sustained AI security server failures can rely on monitoring it already runs, such as a SIEM reading the Claude Enterprise organization's Activity Feed. The Compliance API must be enabled for the organization, or nothing is recorded. Expect one entry per circuit breaker trip rather than one per affected request. Separately, the claude.ai notification center tells administrators about the trip. The activity to alert on is `inference_hooks_circuit_breaker_tripped`.